**Labeling an answer with the model that wrote it**

An interface that shows which Claude model produced each reply shouldn't copy the ID from the request when refusals are retried by the API. A request addressed to `claude-opus-5-5` may be declined and then answered by a fallback model. The response reports the answering model at its top level:

```json
"model": "FALLBACK_MODEL_ID"
```

Here `FALLBACK_MODEL_ID` is a placeholder for the real ID. With server-side fallback, a beta feature of the Claude Messages API, the value to use is this `model` field, or `response.model` in Python.